Rafael clicks the login button while hooking Amplitude up for his retail company's merchandising team, and nothing appears. The form stays put, with no Amplitude login anywhere on screen.

A blocked pop-up is the thing to check. In Claude Tag, the **Sign in to Amplitude as Claude** route opens a separate sign-in window when the admin clicks **Sign in with Amplitude** at the bottom of the connect form, and a browser that blocks pop-ups stops that window from opening.

The fix has two parts: Rafael allows pop-ups for claude.ai in his browser, then clicks **Sign in with Amplitude** again. When the window opens, he signs in as the dedicated Amplitude user made for the connector and approves access. The connector is saved after the sign-in completes and the window closes.